Elena scheduled a 30-second load test against a staging MCP server, with workers opening a fresh session for every call. It ended after about a second with a warning on stderr, while the server was turning away every new session.

This is how the MCP Inspector's `--load-churn` mode (HTTP and SSE only) behaves. A session that fails to open is not a call error; it is counted under `failed` in the summary's `churn` block, with the reasons in that block's `errorMessages`. It does count toward the early stop, though. The early stop ends a run once 50 calls in a row have thrown, or calls have done nothing but throw for a full second. A server refusing every session therefore stops the run in about a second.

Elena's summary carries `"stoppedEarly": { "reason": "consecutive_errors" }`, and the `churn` block tells her why sessions were refused.